Scrolling through per-question results, graduate student Kenji notices several items where a clearly weaker model beat a clearly stronger one. He is tempted to write them up as a surprising finding.

The audit checklist of the eval-audit-and-sweep skill, from Anthropic's "Picking the Right Model" workshop, calls these inverted items and uses them as a smoke test, a quick sign that something may be broken. When results are available, Claude is told to look for individual items where a clearly weaker system outscores a clearly stronger one. According to the checklist, such items far more often reveal a task or grader bug than a genuine capability inversion. Its examples are an ambiguous label, an over-rigid match and a leaked hint. Inverted items make a good starting point for close inspection, so Kenji should read those tasks and their grading first.